`permissions.denyInsteadOfPrompting` is a Claude Code setting, available in v2.1.319 or later, that denies a tool call that would otherwise wait on a permission prompt and lets the turn continue. When it refuses a call, the denial Claude reads can begin like this:

```text
Permission for this tool use was denied. It requires approval, and this session has no approval surface
```

The text is a report about a refused call. It is not a prompt, and the session does not pause for you to reply.